**Q: We score employees' AI chats on things like "stated the goal clearly" and "named the audience." Is that still the standard way to measure AI fluency?**

No, that approach is dated as a measurement. Early work on AI fluency did catalogue behaviors you can observe in an AI conversation, such as clarifying the goal or identifying the audience. Claude Academy's tutorial "Building AI-fluent organizations" says those behaviors are no longer an effective way to measure fluency at scale, because model intelligence has improved enough that AI can handle some of them without the user. They remain decent coaching pointers for someone getting started. For organizational transformation, the tutorial directs leaders to three levers instead: mindsets, skills, and access.